**Stateless service from an MCP server that also speaks the old handshake**

An MCP (Model Context Protocol) client that puts version, identity and capabilities in each request's `_meta`, as revision `2026-07-28` and later define, gets stateless service even from a server that also accepts `initialize`-based clients of `2025-11-25` and earlier. The client can skip `server/discover`. Should its version be refused with `UnsupportedProtocolVersionError`, it picks one that both sides support and sends the request again, and that version governs how it is served. This working pairing is called a modern client with a dual-era server.